A team behind a hotel-booking product keeps one agent definition in a file. They want a test copy under another name, and some deeply nested settings in the file have no matching command-line option. So far they have copied the file and edited it each time.

The Claude API's `ant` CLI reads a complete request body from stdin as JSON or YAML. Every field in that document is sent, even nested ones that correspond to no flag. Flags can be given alongside it: the CLI merges the two, and a flag wins where both set the same field.

```bash
ant beta:agents create --name "My Agent" < body.json
```

If `body.json` contains a different `name`, the request uses "My Agent", and the remaining fields come from the file. The `beta:` prefix is there because agents are in beta.